# How to work on a Claude Code plugin that is also installed from a marketplace

This guide relies on behavior introduced in Claude Code 2.1.71 through 2.1.74 (March 2026). It assumes that a plugin is installed from a plugin marketplace and that you have a development copy on disk.

**Step 1: Load the local copy.** Start Claude Code with the `--plugin-dir` flag:

```
claude --plugin-dir ./my-plugin
```

Version 2.1.74 (March 12, 2026) changed this flag so that a local dev copy overrides an installed marketplace plugin of the same name. One exception applied: a plugin force-enabled by managed settings was not overridden.

**Step 2: Check the plugin's MCP servers.** If the plugin provides an MCP server that you have also configured by hand, open the `/plugin` menu. Version 2.1.71 (March 7, 2026) started skipping plugin-provided servers that duplicated a manually configured one, meaning the same command or URL. This prevented duplicate connections and duplicate tool sets, and the menu showed each suppression.

**Step 3: Point at the marketplace repository.** A marketplace hosted on Azure DevOps or AWS CodeCommit may have a git URL with no `.git` ending. Support for such URLs arrived in version 2.1.72 (March 10, 2026).

**Step 4: Remove a project-scoped plugin for yourself.** Run `/plugin uninstall`. Version 2.1.71 improved this command so that it disabled a project-scoped plugin in `.claude/settings.local.json` and left `.claude/settings.json` unmodified. As a result, teammates were not affected by your removal.